**Q: Thinly covered stock, hardly any analysts. Will the S&P Global tear-sheet skill estimate a price target to fill the gap?**

No. For the Equity Research Tear Sheet, the skill (S&P Global plugin, anthropics/financial-services) tells Claude never to fabricate or estimate any consensus figure. When the tools return the data, a compact analyst consensus block goes below the estimates table with Mean Price Target, # of Estimates, and Buy / Hold / Sell. If price target or recommendation data is unavailable, that block is omitted instead of shown with empty rows.

A thinly covered company may end up with only revenue and EPS estimates, which the skill still considers valuable. If no consensus data exists at all, Consensus Estimates is skipped entirely with the note "Consensus estimates not available."